**Annotated configuration: three MCP server types in one Claude Code plugin**

A plugin's Model Context Protocol (MCP) configuration can mix server types in a single file. The plugin-dev toolkit's server types reference (anthropics/claude-plugins-official) gives this example, with example URLs:

```json
{
  "local-db": {
    "command": "node",
    "args": ["${CLAUDE_PLUGIN_ROOT}/servers/local-db.js", "--db-path", "${CLAUDE_PLUGIN_DATA}/data.db"]
  },
  "cloud-api": {
    "type": "sse",
    "url": "https://mcp.example.com/sse"
  },
  "internal-service": {
    "type": "http",
    "url": "https://api.example.com/mcp",
    "headers": {
      "Authorization": "Bearer ${API_TOKEN}"
    }
  }
}
```

`local-db` is a stdio (standard input/output) server started with `node`. Stdio uses a process transport and is bidirectional and stateful. The reference recommends it for local tools or custom servers, the lowest latency, file systems or local databases, and servers distributed with the plugin.

Its two paths use different variables. The script is under `${CLAUDE_PLUGIN_ROOT}`, which does not survive plugin updates and so should not hold data. The database file is under `${CLAUDE_PLUGIN_DATA}`, which does survive updates. That folder exists once per plugin, and all projects share it.

`cloud-api` uses SSE (server-sent events), whose transport is HTTP/SSE. It is stateful and runs server→client. SSE is the recommendation for hosted services, OAuth, automatic reconnection and official MCP servers such as Asana and GitHub.

`internal-service` is a request/response HTTP server with a bearer token header. HTTP is the only stateless type. The fourth type, WebSocket, is absent from this file and is bidirectional and stateful.